Some comment events on a published Claude artifact concern one comment, while others act on a whole thread. Posting a comment, editing it as its author, or sending it to Claude and withdrawing it point to a single comment, so the Claude API's compliance feed (`GET /v1/compliance/activities`) includes that comment's identifier. Resolving, reopening or deleting a thread, changing its activation, or a Claude session resolving it are thread-level actions, and when performed without a comment the identifier is left out. On `claude_artifact_commented` records, the comment's identifier is `claude_artifact_comment_id`, and the thread's is the optional `claude_artifact_comment_thread_id`.